**Choosing Between Claude Managed Agents and the Messages API: A Decision Guide**

Claude Platform offers more than one surface to build on, and the shape of the job narrows the choice. Three questions settle most cases.

*Is the thing being built an agent?* If so, start from Claude Managed Agents. It is the default surface for agents on Claude Platform.

*Is it a large job that repeats one step across many items?* Work of this kind can be written directly on the Messages API, and Managed Agents is a second way to build it. Picture several thousand support tickets, each of which needs a few rounds with the model before it is resolved. That job is large and repetitive, so both surfaces deserve consideration.

*Is the job small, or does each item need at most one call to the model?* Then Managed Agents is not aimed at it. Labeling product reviews with a single request apiece falls in this group, however many reviews there are.

When the answers point toward Managed Agents, two trade-offs remain to be weighed against the Messages API version:

- The files that the job works on must be uploaded, or a GitHub repository must be mounted.
- Managed Agents is in beta.

One check comes before any commitment: Managed Agents may not be offered on the platform that the developer uses to reach Claude. Confirm its availability there first, because neither the default for agents nor the fit for large jobs applies on a platform that lacks it.